A wedding-planning assistant on Claude Fable 5.2 updates the guest count inside its system prompt whenever an RSVP arrives, and the Messages API rejects the next request. The edit invalidates the thinking blocks that follow it in the history. The developer needs live chats working before the code can be restructured.

A beta setting changes the rejection into a discard. Set `thinking.block_binding.prefix_mismatch_behavior` to `"drop_block"` and send the `thinking-binding-controls-2026-08-01` header. The Messages API then drops the invalid thinking blocks and accepts the request, which is what the Message Batches API does by default.

The setting has a price. In Anthropic's testing, when earlier thinking was dropped on every turn, Claude Fable 5.2 thought again and used more output tokens. The developer should measure output tokens on real planning conversations before relying on `"drop_block"`.